**Q: Binder-gauntlet PD-L1 sample: why shuffled PD-1 and barstar?**

Both are negative controls in the PD-L1 reference panel of the binder-gauntlet skill (GitHub repository anthropics/life-sciences), and they fill different roles. Shuffled PD-1 is the "no fold" negative: a scrambled version of the receptor PD-1's sequence that keeps the same composition. It is not downloaded as such; it is made in-session from the PD-1 chain of PDB entry 4ZQK. Barstar is the "folded, unrelated" negative, and it is cut from a barstar chain of PDB entry 1BRS, the barnase–barstar complex. Like every control in the panel, these two go through exactly the screen that is used for the binder designs.